**Q: I look after a few Claude Enterprise organizations, and they're all set up differently. One has only Chat, one has only Cowork, and one has both. What does each need before it can move to the combined experience?**

The setting you want is Chat and Cowork unified, and the path depends on the starting point:

- **Chat only:** Turn on Chat and Cowork unified. There is no need to turn on Cowork or Cowork in the cloud separately.
- **Cowork only, or Cowork plus Cowork in the cloud:** Turn on the Chat capability first, then turn on Chat and Cowork unified.
- **Chat and Cowork:** Confirm that Cloud code execution and file creation is on, then turn on Chat and Cowork unified.

All three organizations must have Cloud code execution and file creation on.